A rollup of gas and fee sub-transactions in TRES Finance loses its FEE entries if `subtxType: GAS` is added, because that filter narrows the rule to GAS. The addition is also redundant, as the `tres-rollup-review` skill of the TRES Finance plugin for Claude Code points out: `fees: ONLY` by itself keeps GAS and FEE and is all that such a rule needs. `ONLY` is one of three values, next to `EXCLUDE` (GAS/FEE dropped) and `INCLUDE` (everything kept), of the rollup rule's `fees` setting.